**Tracing one tool result back to its origin**

Take a result that Anthropic has just received from your server during a Claude Managed Agents (beta) session and follow it backward. A process on your machine produced it by running a tool call that Claude requested from Anthropic's side. Before that, the process claimed the session and fetched the agent's skills along with the session's memory stores. Earlier still, Anthropic enqueued the session as a work item when you created it. The process is the environment worker, and the queue it serves is a `self_hosted` environment.